When a consulting contract ended at a shipping-container lessor, IT removed the consultant's accounts and closed the ticket. He had been the one to deploy the link between claude.ai and the firm's private leasing server, and both of its tokens had passed through his hands.

Removing his accounts left those tokens working. In a Claude Enterprise MCP tunnel, which exposes a private Model Context Protocol (MCP) server to claude.ai, a token remains valid after the person who created or deployed it leaves.

The offboarding ticket needs more steps. The team replaces any connect token he handled, which is the token `tunnel-client` uses to connect to Anthropic. An Owner, meaning a member with the Owner or Primary Owner role, revokes the setup token. Afterward the team checks the tunnel's certificate authorities (CAs), since a setup token is what adds a CA to the tunnel.